**I keep mixing up what goes under Progress and what goes under Plans when Claude drafts these for me. How are they supposed to differ?**

One reports what is done and the other looks ahead. In the 3P format (Progress, Plans, Problems) defined by the internal-comms skill in Anthropic's anthropics/skills repository, Progress holds what the team has accomplished, concentrating mainly on things shipped, milestones achieved and tasks created. Plans holds what the team intends to do over the next time period, and it should concentrate on whatever is top-of-mind and really high priority for the team. A feature that already shipped belongs under Progress, while a high-priority piece of work still to come belongs under Plans.